At a furniture manufacturer, servers have no direct path to the internet. Everything leaving the plant's network goes through one HTTP gateway that relays requests on the servers' behalf. A developer who built a parts-inventory Model Context Protocol (MCP) server assumes this blocks planners from using it in claude.ai, and he starts drafting a request for an exception.

The exception may be unnecessary. An MCP tunnel in Claude Enterprise exposes a private MCP server as a custom connector, using a stack of containers that runs in your network. That stack needs outbound connections, and it can reach Anthropic through an HTTP forward proxy, which is what the gateway is. He can route the stack's outbound traffic through it. The forward proxy is separate from the stack's own `mcp-proxy` container, whose job is to match each incoming request's hostname to a route.